# Design note: managing the tool surface of an order-support agent

**Context.** The agent is built with the TypeScript Claude Agent SDK. It must read orders from our database, check shipments through a carrier's API and issue refunds under our own rules. Custom tools fit all three jobs: they are functions we write, Claude calls them during a conversation, and the SDK's in-process MCP server is how Claude gets access to databases, external APIs and domain-specific logic.

**Decision 1: pre-approve lookups.** `get_order` and `track_shipment` go on the allowed tools list, which approves their calls in advance.

**Decision 2: gate refunds.** `issue_refund` should not run unattended. In the TypeScript SDK, a `permission_policy` for a tool can require approval for Claude's calls to it or block them. We add that policy to the config object that comes back from `createSdkMcpServer()`.

**Decision 3: trim the built-ins.** The agent needs few of the SDK's built-in tools. Passing a `tools` array that lists only the ones we want removes the others from Claude's context. This setting is separate from the allowed tools list: one controls which built-ins Claude has, and the other controls pre-approval.

**Decision 4: allow parallel reads.** The two lookup tools change nothing, so each gets the `readOnlyHint: true` annotation, which lets Claude call them in parallel. `issue_refund` has side effects and does not get the hint.

**Decision 5: plan for growth.** Other teams intend to contribute tools. When the catalog becomes large, we will adopt tool search, the feature that loads tools on demand.